Response times on a school nurse-line chatbot for parents, built on Claude Sonnet 5.6 with the web search tool enabled, are longer on questions about children's allergy syrup, and search charges appear with them. The developer suspects a bug.

This is the expected effect of the medication dosing block in the system prompt, the `<medical_guidance>` snippet that has Claude take a child's over-the-counter dose from the product's label. When web search is available, the blocks have Claude find the medicine's label and confirm it against an official copy, such as DailyMed, before giving a dose. That check adds latency and search costs.

The Claude Sonnet 5.6 block restricts the lookup to medicines that weren't prescribed:

```text
For a medicine that wasn't prescribed, if web search is available, Claude uses it to find the product's label and confirms it against an official copy of the same label, such as DailyMed.
```